**Would a different model file these expenses better?**

A bookkeeping app for freelancers uses Claude to categorize expenses. Users occasionally report odd results, such as a laptop filed under travel, and the developer wonders whether another Claude model would help. All he has is a folder of complaint screenshots.

What he needs first is a good evaluation set, the most important step in deciding whether to upgrade or change models. The process has four parts:

1. Create benchmark tests specific to the use case, here expenses with known correct categories.
2. Run the candidate models with the app's actual prompts and data.
3. Compare them on accuracy of responses, response quality and handling of edge cases, such as refunds or mixed receipts.
4. Weigh the tradeoffs between performance and cost.

The complaint screenshots become edge-case tests in step one.